**Separating a Claude Code plugin's label from its identifier**

An author who wants users to see a readable label for a Claude Code plugin should not put that label in the plugin's name. Any name form other than kebab-case draws a warning from `claude plugin validate`, so the name should look like `deploy-helper`. It should also never change, since installing, enabling, and configuring all refer to `name@marketplace`, as in this command:

```bash
claude plugin install deploy-helper@your-marketplace
```

The user-facing label belongs in the `plugin.json` field called `displayName`.